Farah, a contractor building a Zoom attendance bot in C++, wrote handlers for only the two meeting events she cares about. The build stops with "invalid new-expression of abstract class type".

The Zoom plugin's Linux Meeting SDK guide explains the cause. Event listener interfaces in the Zoom Meeting SDK for Linux, such as `IMeetingServiceEvent` and `IMeetingParticipantsCtrlEvent`, have many pure virtual methods. All of them must be implemented, even with empty bodies, or compilation fails with that error.

Farah's fix is to open the SDK header for each interface she subclasses, since the headers give the complete list, and add every missing method. Methods she doesn't need can have empty bodies. The guide notes that specific methods and types may vary by SDK version, so she should check the headers of the version she is compiling against.